Until now, a documentation-hosting startup has launched its broken-link agent on demand, with a repository attached, stored credentials and a cost ceiling. The weekly version needs all three.

A Claude Managed Agents deployment (beta header `managed-agents-2026-04-01`) fires sessions on a schedule, and CreateDeployment supports optional session settings the same way CreateSession does. That covers `resources`, `vault_ids` (vault credentials for MCP auth and environment variables) and `budget`:

```json
{
  "name": "Weekly link check",
  "agent": "agent_abc123",
  "environment_id": "env_abc123",
  "resources": [
    { "type": "github_repository", "url": "https://github.com/owner/repo", "authorization_token": "ghp_..." }
  ],
  "vault_ids": ["vlt_abc123"],
  "budget": { "type": "limit", "max_list_cost": { "amount": "500", "currency": "USD" } },
  "initial_events": [
    { "type": "user.message", "content": [{ "type": "text", "text": "Find broken links." }] }
  ],
  "schedule": { "type": "cron", "expression": "0 20 * * 5", "timezone": "America/New_York" }
}
```

The deployment's `budget` is copied onto each session it fires. Amounts are in cents, so every weekly session carries a $5 cap.